When a colleague retired from a port authority's IT team, Samuel worried about two loose ends: learning when the staff directory altered an administrator's Claude account, and finding the sync credentials that the retiree had created.

Claude for Government release 2026.11.24.1 addressed both for directory sync, also called SCIM. It added emails to tenant administrators when directory sync changes the address of a tenant administrator or Primary Owner, or turns a tenant administrator's account off or on. Samuel, a tenant administrator himself, gets such an email when the sync turns the retiree's account off. The release also added a **Needs replacing** mark on the **Identity and access** page for SCIM tokens whose creator is no longer an active tenant administrator. Samuel opens that page in the tenant portal, finds the retiree's token marked, and replaces it.